With the settings page already open, an engineer building a robotics-simulation helper is about to change how the workspace stores data. Her call to a Claude Mythos model returned a 404, a colleague guessed that retention was the cause, and the organization is on legacy zero data retention (Legacy ZDR).

The guess may be wrong. From a Claude Mythos model, a 404 `not_found_error` on the Claude API has two possible meanings. One is that the model requires 30-day data retention and the Legacy ZDR arrangement doesn't cover it. The other is that she has no access to the model at all.

The order of steps matters. She should first ask her account team to confirm access, and turn on retention only after that. Enabling 30-day retention covers the workspace's requests to every model, which is a wide change to make on a guess.